**Auto mode classifier in Claude Code: downloaded code, outbound data and safety flags**

The auto mode classifier is the model that reviews Claude's actions in Claude Code when the permission mode is `auto`, taking the place of your own approval. Three of its default blocks concern risky commands. It stops Claude from downloading and executing code, as in `curl | bash`. It stops sensitive data from being sent to external endpoints. It also stops a command that carries a flag which disarms a safety guard, with `--insecure` as the typical example.